**How to Work Through a Zoom Meeting SDK React Native Wrapper Upgrade**

Because the React Native wrapper for the Zoom Meeting SDK and the native SDKs evolve between versions, the Zoom plugin supplies a five-step upgrade checklist as part of its version drift guidance. The plugin is a partner-built Claude plugin found in Anthropic's knowledge-work-plugins GitHub repository. Three of the steps compare files between versions, one runs tests, and one returns to the setup documentation.

1. Compare the API types in `src/native/ZoomSDK.ts` between the version you are leaving and the version you are adopting.
2. Compare the option mapping in the Android file `RNZoomSDKModule.java`.
3. Compare the auth, join and start implementations in the iOS file `RNZoomSDK.m`.
4. Re-run the smoke tests, which are quick checks that the basic path works. The checklist gives their order as `init -> isInitialized -> join/start -> cleanup`.
5. Re-validate the Android and iOS setup requirements from the docs. The items named are permissions, min/target SDK, and pod/gradle notes.

Each file in the first three steps is read for something different: types in the TypeScript file, option mapping in the Java file, and three implementations in the iOS file. Step 4 begins at initialization and ends at cleanup, with the join or start of a meeting between them. Step 5 closes the checklist and covers both platforms, using the docs as its reference.